**Attaching a file resource to a session in PHP**

When PHP code adds a file to a Claude Managed Agents session on API version `2026-10-21`, it does not have to say that the resource is a file. The SDK supplies `'file'` whenever the `type` argument is absent. There are two correct ways to update an older call that passed an enum case: delete the argument, or write the string `'file'`. The method in question is the beta `$client->beta->sessions->resources->add()`.